The `error` that an approval gate returns from a handler, in the Claude API Go SDK's beta tool runner (`BetaToolRunner`), is how a denial reaches Claude. An approval gate is a check at the start of a tool's handler. The runner sends its error back as a `tool_result` with `is_error: true`, which is an ordinary error result. Because the handler returns at the gate, the work after it never runs.

```go
return anthropic.BetaToolResultBlockParamContentUnion{}, fmt.Errorf("denied by the user: %s", input.To)
```